A translation agency's project tool has been pinned to claude-sonnet-4-6 and claude-opus-4-6 for some time. Its developer wants to replace a fragile "reply only in JSON" prompt and wonders whether that forces a model upgrade first.

It doesn't. Both models support structured outputs, the stable Claude API feature that takes a JSON schema for the response. The supported Sonnet models are claude-sonnet-4-6, claude-sonnet-5, claude-sonnet-5-5 and claude-sonnet-5-6. On the Opus side, support covers claude-opus-4-5-20251101, claude-opus-4-6, claude-opus-4-7, claude-opus-4-8, claude-opus-5, claude-opus-5-5 and claude-opus-5-6.

The version matters when the schema is written. Some rules and limits differ on Claude 5.5 and earlier models, a group that includes the agency's two pinned models, so a schema should be retested when the tool moves to claude-sonnet-5-6 or claude-opus-5-6.